A deleted paragraph mark in Word XML means "merge this paragraph into the next", as Anthropic's docx skill puts it. It is written like this:

```xml
<w:pPr><w:rPr><w:del w:id=".." w:author=".." w:date=".."/></w:rPr></w:pPr>
```

On its own the mark only joins two paragraphs. Deleting a paragraph outright as a tracked change takes the mark plus a `<w:del>` around every run. Position matters too: the `<w:del/>` must come before the other children of the rPr, because their order is schema-enforced.